**400 from Bedrock: "output_config: Extra inputs are not permitted"**

*Asked by an engineer debugging a failure:* My InvokeModel call to Claude on Amazon Bedrock sets effort on a system message and returns `messages.2.output_config: Extra inputs are not permitted`. What does it mean?

**Answer:** You're using per-message effort, the beta feature in which a `role: "system"` message sets `output_config.effort`, and one of its two requirements is probably unmet. The error's general form is `messages.N.output_config: Extra inputs are not permitted`, where `N` gives the index of the `system` message in `messages`. Yours points to index 2. Confirm first that the request sends the `mid-conversation-output-config-2026-07-01` beta. Then confirm that your model supports per-message effort on the `bedrock-runtime` endpoint. A request missing either can get this 400.